Ruby 3.3 is the default Ruby in Claude Managed Agents (beta) cloud sandboxes, and the `ruby` command runs it. Ruby 3.1 and 3.2 are installed as well, and Bundler and RubyGems handle packages. To put the current shell on a different version, source the `use-ruby-*` script that belongs to that version. The script is on `PATH`, so the agent does not need to know its directory.